The tres-finance MCP server needs a specific set of permissions in the MCP config before the TRES Finance plugin's `tres-erp-rule-suggestions` skill can use it. `get_viewer` identifies the connected organization. `graphql_query` and `graphql_mutation` execute GraphQL queries and mutations. The server also needs read/write access to six entities: `internalAccount`, `integrationAccount`, `erp`, `subTransaction`, `transaction` and `report`.